Whether an application calls Claude on AWS, Google Cloud, Microsoft Foundry or the Claude API itself, it can test how token spend and time change from level to level. On AWS that covers Amazon Bedrock, Amazon Bedrock (bedrock-runtime) and Claude Platform on AWS. On Google Cloud it covers both the Anthropic managed and the Google managed offerings of Claude Models. The feature, comparing effort levels, is stable on all seven. ZDR (zero data retention) eligibility applies, although Covered Models carry restrictions.